**All green on our dashboards: every Claude API request succeeds and the error rate is flat. Can I report that prompt caching is healthy?**

Not on that evidence. A request that misses the prompt cache still succeeds, so success rates and error counts look the same whether caching works or not. That is why the costliest caching failure in production is a silent one: nothing announces it, and the bill is simply higher.

The only ground truth is the `usage` object in each response. It has `cache_read_input_tokens` for tokens served from cache, `cache_creation_input_tokens` for tokens written to cache, and `input_tokens` for tokens processed at full price. Look at those numbers on real traffic before you report anything about cache health.